A ferry operator's TypeScript developer already validates booking inputs with Zod and is dreading a second job: describing those same inputs in JSON so that Claude can call the booking functions.

The Tool Runner in the Claude SDKs, a beta feature, makes that second job unnecessary, because it produces each tool's JSON schema automatically. What it reads depends on the language:

| SDK language | Schema is generated from |
|---|---|
| TypeScript | Zod schemas |
| Python | function signatures |
| Java | annotated classes |
| Go | `jsonschema` struct tags |
| Ruby | `BaseTool` subclasses |

For the ferry service, the Zod schemas are what the tool schemas come from. Hand-written JSON is still needed for the manual tool-use approach, for SDKs without tool runner support, and for PHP's `BetaRunnableTool`, which wraps a run closure around a schema the developer writes.